# Relaunching into a Claude Desktop version installed while the app is open

A newer Claude Desktop version can be installed on a device while a user still has Claude running. Release v3.6556.1 (2026-10-22) made the open app offer a relaunch into the new version in that situation, on macOS, on Linux, and with the Windows MSIX package. This was a change to the managed configuration key `disableAutoUpdates`.